**Incident review: Safety Case files that were set to expire in a year stopped doing so**

*System.* An Amazon S3 bucket used as customer-owned storage for Enterprise Frontier Safeguards (EFS, in beta). Customer-owned storage keeps a workspace's Sealed Safety Data in a bucket in the customer's own cloud account. This bucket was created from the Terraform setup file that the Claude Console provides.

*Intended state.* The team had set `review_expiry_days` to 365. That variable, named `ReviewExpiryDays` in the CloudFormation template, is the number of days after which Safety Case files and the team's responses expire. It accepts up to 9,999. Because a file expires even if its review isn't complete, the team had asked its Anthropic account team before going below the default.

*What happened.* An engineer ran another apply and didn't pass the variable. Terraform applies that omit `review_expiry_days` return it to the default of 2,555 days, about 7 years.

*Reach.* The reset wasn't limited to new files. Any new number also governs the files that are already in the bucket, so existing Safety Case files and responses moved to the 2,555-day schedule. Summaries were unaffected: a summary expires after 28 days if that's sooner than the configured number, and 28 is sooner than both 365 and 2,555.

*Restoring the value.* Going from 2,555 back to 365 is a reduction, and a lower number can expire older files and remove earlier versions. The team therefore looked at the age of the bucket's files, including those with unfinished reviews, before it applied 365 again.

*Action items.*
1. Pass `review_expiry_days` on every apply.
2. Treat any change to the number as a change to existing files.